Kenji works on a login service and wants a second pair of eyes on risky changes. He has been opening a separate chat for security checks so that the review stays apart from his main work.

A subagent in a Claude Code plugin does this job. It is a separate assistant, with its own instructions and its own context window, that Claude can delegate a task to and get a result back from. Each Markdown file under the plugin's `agents/` folder defines one:

```markdown
---
name: security-reviewer
description: Reviews code changes for security issues. Use after edits to authentication or input handling.
model: sonnet
---

You are a security reviewer. Read the changed files and report injection, authentication, and secrets-handling risks.
```

The frontmatter names the subagent and says when to use it. The body below the frontmatter is its system prompt, so Kenji writes his review checklist there.